**Q: My home network is flaky, and one hung request once froze an entire parallel job. How does the Claude orchestration mode example avoid that?**

It puts a time bound on every individual API call. In the Python example for the Claude API, each parallel subagent runs its own small agent loop, and every request in that loop carries the same argument:

```python
REQUEST_TIMEOUT_SECONDS = 600

with client.messages.stream(
    model=model,
    max_tokens=64000,
    messages=messages,
    timeout=REQUEST_TIMEOUT_SECONDS,
) as stream:
    response = stream.get_final_message()
```

The snippet leaves out the system prompt, effort and tools for brevity. With the timeout in place, a dropped connection degrades only the subagent that owned it, and the rest of the run doesn't stall behind it. The 600 seconds apply per request, not per subagent, and shell commands have a separate `BASH_TIMEOUT_SECONDS` of 60.